Omar maintains a small tool that adjusts Claude spending caps for a law firm. It logs only "request failed", so when a call breaks and he wants help from support, he has nothing specific to give them.

Errors from the Claude Enterprise Admin API, which is in public beta for Enterprise plans with usage credits enabled, come back in a consistent body:

```json
{"type": "error", "error": {"type": "<error_type>", "message": "..."}, "request_id": "req_..."}
```

The `error.type` field names the kind of failure, such as `api_error` for a 500, and `error.message` describes it. The `request_id` field is always present, and it is the value to quote when contacting support. Omar should have his tool log all three on every failure, so the `req_...` value is on hand when he opens a ticket.